**Q: I thought listing a Claude Managed Agents session's files would return only what the agent produced, but my uploaded CSV is in there too. Did I do something wrong?**

That result is expected. In the Anthropic Python SDK, `client.beta.files.list` with `scope_id` set to a session ID returns every file in that session, meaning both the inputs you uploaded and the files the agent wrote. Check the `downloadable` attribute to separate them:

```python
outputs = client.beta.files.list(
    scope_id=session_id, betas=["managed-agents-2026-04-01"]
)
generated = [f for f in outputs.data if f.downloadable]
```

Keeping the files where `downloadable` is true leaves only agent-generated outputs, such as reports and charts. The call is beta and passes `managed-agents-2026-04-01` in `betas`. The Claude Cookbook's Slack data analyst bot uses this filter so that users don't receive their own input back.